**Our browsing agent already consults the advisor on most tasks. I assume a turn-2 reminder can only hurt at that point?**

Not necessarily. Anthropic tested a turn-2 nudge, a user message reminding the executor model to call the advisor model, on a browse workload where the baseline call rate was already 86 percent. Advisor use went up, and task performance did not suffer.

That result covers one workload with the beta advisor tool in the Claude Messages API, and another test went the other way. Where the first advisor call normally came at turn 7 or later, the same early nudge correlated with a 3 to 4 percentage-point drop in task performance. Look at when your executor first calls the advisor, not just how often, and skip the nudge for Opus executors.